**Q: Quick sanity check: 2 million tokens in, half a million out, Claude Mythos 5.2. What do I owe, and does batching change it?**

At base prices that job costs $36. Claude Mythos 5.2 charges $8 per million input tokens and $40 per million output tokens, so the input comes to $16 and the output to $20. The Batch API takes 50% off both input and output, which makes the effective rates $4 and $20 per million tokens and brings the same job down to $18. These figures leave prompt caching aside, as it has its own rates. Claude Mythos 5.2 is open only to organizations verified through Anthropic's verification programs.